# Worked Example: Adding and Reading Back a Plugin Version in Go

A developer maintains an organization plugin and wants to add a version, list all versions and then read one back. The Anthropic Go SDK groups plugin management under `client.Organization.Plugins`. Its own methods (`New`, `Get`, `Update`, `List`, `Delete`) act on the plugin itself, while `Versions`, `InstallationSettings` and `Shares` are sub-resources. This job belongs to `Versions`.

Assume that `client` is an SDK client, `ctx` is a `context.Context`, and `pluginID` and `version` are strings. The params values have these types:

- `newBody` is an `anthropic.OrganizationPluginVersionNewParams`.
- `listQuery` is an `anthropic.OrganizationPluginVersionListParams`.
- `getParams` is an `anthropic.OrganizationPluginVersionGetParams`.

```go
created, err := client.Organization.Plugins.Versions.New(ctx, pluginID, newBody)
if err != nil {
	return err
}
page, err := client.Organization.Plugins.Versions.List(ctx, pluginID, listQuery)
if err != nil {
	return err
}
one, err := client.Organization.Plugins.Versions.Get(ctx, version, getParams)
if err != nil {
	return err
}
fmt.Println(created, page, one)
```

The first call sends POST /v1/organizations/plugins/{plugin_id}/versions, and `created` is an `*anthropic.PluginVersion`. The second reuses that path with GET, so `page` is a `*pagination.PageCursor[anthropic.PluginVersion]`. Both calls take the plugin ID as their string argument.

The pattern changes on the third call. `Versions.Get` requests GET /v1/organizations/plugins/{plugin_id}/versions/{version}, and the string that it accepts is the version rather than the plugin ID. Its result, `one`, has the same `*anthropic.PluginVersion` type as `created`.